**Do Foundry and Claude Platform on AWS match the Claude API for pre-send counts?**

*We prototyped on the Claude API and trim long prompts based on their token count. Production will be split between Microsoft Foundry and Claude Platform on AWS. Any coverage gaps by model?*

There are none. Microsoft Foundry and Claude Platform on AWS both make token counting available for the Messages API across all models, which is the same coverage the Claude API has. Measuring a message's input tokens before sending it remains possible on both production targets.

Keep Claude Platform on AWS distinct from Amazon Bedrock (bedrock-runtime). That is a separate platform, where counting goes through Amazon Bedrock's `CountTokens` API and covers only Claude Opus 4.6, Claude Opus 4.5, Claude Sonnet 4.6 and Claude Haiku 4.5.